Claude Platform on AWS provides programmatic tool calling, where Claude's code calls your tools from a code execution container, through the Messages API. The supported models are Claude Fable 5.2, Fable 5.1, Fable 5, Opus 5.6, Opus 5.5, Opus 5, Opus 4.8, Opus 4.7, Opus 4.6, Opus 4.5, Sonnet 5.6, Sonnet 5.5, Sonnet 5, Sonnet 4.6, and Haiku 5.5. The Mythos family is missing from that list: Claude Mythos 5.2, Mythos 5.1, Mythos 5, and Mythos Preview are all unlisted on this platform.